**Questions and Answers: Newfront's Benefit Assistant**

*What is it?*
The benefit assistant is a Claude-powered tool from Newfront, an insurance platform. It gives employees instant answers about coverage limits, eligible expenses and life event changes. It is available 24/7, so employees do not have to wait on HR emails or business hours.

*How did Newfront choose a model for it?*
According to Anthropic's customer case study, Newfront came to Claude while searching for an AI to power its benefits chatbot. It had put together twenty critical customer questions, about specific benefit plans, insurance terminology and complex coverage scenarios, that existing AI models struggled to answer.

*What distinguished Claude in that test?*
The case study, which does not name the Claude model version, says that other models responded generically while Claude drew on specific details from individual client plans. Claude also understood complex insurance terminology and gave employees clear, accessible explanations of it.

*Does the assistant handle personal topics?*
Gordon Wintrob, Newfront's co-founder and CTO, said that it does: "Whether it's questions about prescription sunglasses coverage or help during a divorce, the assistant handles sensitive inquiries privately and accurately."

*How much is it used, and what does HR gain?*
The case study reports that the assistant handles hundreds of thousands of inquiries annually. By taking routine benefits questions off their hands, it saves HR teams a full month of productivity per year.